Auctions run around the clock on a vintage-watch marketplace, and the appraisal agent looks up internal records throughout. The team is replacing its certificate authority and cannot find a quiet hour for it.

No quiet hour is needed. An MCP tunnel (research preview on Claude Platform, routing traffic to MCP servers in a private network) holds up to two active CA certificates, which Anthropic uses to verify inner TLS to the team's proxy. An admin works in this order:

1. Register the new certificate in the **Certificates** section of the tunnel's detail page in the Claude Console, leaving the old one active.
2. Redeploy the proxy with the new key pair.
3. Confirm that traffic is flowing.
4. Click **Revoke** on the old certificate's row.

The old certificate does not vanish afterward; the list keeps it with a **Revoked** badge.